**Q: Which phrases in a Claude API prompt cost the most?**

Instructions that trigger actions. Two stood out in benchmark measurements:

- "Verify twice" added 48% to per-case cost, through duplicate lookups and re-deliberation.
- "Be maximally thorough" added 39% to per-case cost, through unneeded tool calls.

Both are only a few words long, so their own tokens aren't the expense. The cost comes from the additional work they set off on each case. If your prompt has wording like this, read some transcripts for repeated lookups and tool calls that contributed nothing, then test a version without the instruction. These percentages indicate the shape of the result and aren't guaranteed for a particular Claude model, so re-measure on your own eval.